**Reviewing a brand-new repository**

A solo app developer has just made the first commit in a fresh repository and wants Claude Code to review it. Later she plans to run the same review from a script. She is unsure what happens when there is little or no history to compare against.

Claude Code 2.1.277 settled several of these cases for the `/ultrareview` command. A new repository's first commit is reviewed in full. When there is nothing to review, the messages say which case she is in and offer a command that reviews her latest commit.

Her script faces a stricter rule. In non-interactive sessions, the release changed `/ultrareview` to refuse when the repository has no base branch or shared history. A refusal from her scripted run may therefore mean that one of those is missing.